**Q: Any downside to stuffing lots of sites into `allowed_hosts` so searches return more? Claude Managed Agents, `limited` networking.**

Yes, a security one. In an environment with `limited` networking, `allowed_hosts` applies to the `web_search` and `web_fetch` tools, but a host you add for their sake is also open to the sandbox, the container where the session's file and bash tools run. Adding `docs.example.com` so that `web_fetch` can read it opens `docs.example.com` to the sandbox as well.

The opposite cost is real too: leave a host out, and `web_fetch` returns an error result for it while `web_search` omits its results. Review each addition as a grant to both the web tools and the sandbox, and list only the hosts that the job needs.